Early one morning, a data engineer at a grocery delivery company gets a message from marketing: some numbers in Braze look stale, and nobody knows whether the overnight sync finished. He wants to see what is connected and check on the job.

The Braze connector for Claude, listed in the Claude marketplace, includes two integration tools in its tool list:

```
get_integration_list
get_integration_job_sync_status
```

The first name points to a list of integrations, which addresses his question about what is connected. The second points to the sync status of an integration job, which addresses whether the sync finished. Both are `get_` tools for reading. Integrations are outside the connector's limited write support, which covers content blocks, email templates, and media library asset uploads, so no listed tool creates or changes an integration.